**Q: Our platform team keeps growing, and I'm the one handling people, team workspaces and keys by hand in the Claude Console. It eats my mornings. Can any of this be automated?**

Yes, with the Admin API. For a Claude Console organization, the kind used to build with the Claude API, it manages three things from code: members, workspaces and Developer API keys.

Members are the people in the organization, each with one organization role such as admin or developer. Workspaces are where requests to Claude run, and one you add can have its own members and its own spend and rate limits. Developer API keys call Claude in one workspace or several.

Start by getting the credential. A Console Admin API key manages the whole organization, and only admins create it.